**Briefing: Anthropic's November 2025 article on Claude Code at Y Combinator startups**

On November 17, 2025, Anthropic published "How three YC startups built their companies with Claude Code." YC is Y Combinator, a startup accelerator, and Claude Code is Anthropic's agentic coding tool.

**Background on the accelerator.** By the article's count, Y Combinator had launched over 5,000 companies since 2005, and their combined valuation was over $800B. Airbnb, Stripe and DoorDash were named as examples.

**The argument.** Anthropic contended that agentic coding tools like Claude Code were fundamentally changing how YC startups build and scale, and it made three specific claims:

- Founders can ship products directly from the terminal.
- Development cycles shrink from weeks to hours.
- Even non-technical founders can compete with established players from day one.

These are Anthropic's own claims about a category that includes its product, and it illustrated them with interviews at three companies.

**The companies.** Each startup was identified by its YC batch label. HumanLayer (F24) was described as having built its entire platform with Claude Code and as having pioneered context engineering practices with it. Ambral (W25) was scaling AI-powered account management with sub-agent powered workflows. The third, Vulcan Technologies (S25), was using Claude Code to tackle regulatory complexity for the government and industry.